**If extra usage gets switched off for our organization, do we lose the org-wide spend limit we configured?**

No, the figure is preserved. In the Claude API's beta List Spend Limits response (`GET /v1/organizations/spend_limits`, with `anthropic-beta: spend-limit-reads-2026-09-26`), the `organization` limit shows `is_enabled: false` while extra usage is off for the organization. Its `amount` is kept, and that amount applies again once extra usage is switched back on.

Two details matter when you read this flag. It is read-only, so it reports the state and isn't something you write. It also only varies on the `organization` limit: every other limit, such as a `user` limit, always reports `is_enabled` as `true`.